Users of a houseplant care app tap "Ask about my plant" and get nothing back. In the server log, the developer finds the same line after every call to the Claude API:

```text
Your credit balance is too low to access the Anthropic API. Please go to Plans & Billing to upgrade or purchase credits.
```

Requests return this message when the organization's credit balance is exhausted. In this case the app's Claude Console organization was linked to a Claude Max plan, the month's $100 USD of included API credits had been spent, and no purchased credits were there to take over.

The developer can wait for the next monthly API credits, since requests stay stopped until they arrive. To bring the app back sooner, he can purchase credits or turn on auto-reload on the Console Billing page, `platform.claude.com/spending/billing`.